**Running a tool in your own code instead of in the agent**

When a Claude Managed Agents agent needs a function that the developer's own application executes, such as an order lookup, the work has to be handed to the API client. The client learns of each call through an `agent.custom_tool_use` event, which also tells it the next step to take. The tool kind that behaves this way is the custom tool, declared as `"type": "custom"` among the agent's `tools`. The Create Agent endpoint is in beta, so include the header value `managed-agents-2026-04-01` with the request.